**Filling in a feature matrix. For "turn off thinking" in Claude: release status, platforms, data retention?**

The status is stable on all seven platforms that offer it: the Claude API, Microsoft Foundry, Amazon Bedrock, Amazon Bedrock (bedrock-runtime), Claude Platform on AWS, Claude Models on Google Cloud (Anthropic managed) and Claude Models on Google Cloud (Google managed). For the retention column, the feature is eligible for zero data retention (ZDR), with the caveat that restrictions apply to Covered Models. One footnote holds for every platform: Claude Sonnet 5.5 takes `between_tools`, Claude Haiku 5.5 and Claude Opus 5 take `disabled`, and all three need `high` effort or lower. Mark it as Messages API only, because thinking is always on in Managed Agents.